One locked setting versus two is how the cloud platforms compare on geographic control for Claude. Storage and endpoint processing geography, called workspace geo, cannot be configured on either. The additional restriction covers the workspace's inference geo settings, the workspace-level controls over where inference runs, and it is stated only for Claude Models on Google Cloud (Anthropic managed). Claude Platform on AWS lists just the workspace geo limit for data residency.